**Cross-package changes in Claude Code**

A cross-package change is a single modification that touches several packages of a monorepo. The typical case is updating a shared type along with every call site that uses it. Two techniques help Claude Code keep such a change consistent. The first is to give Claude the whole change in one session, with the shared edit and its call sites handed over together. The second is to plan before editing, using plan mode, in which Claude writes the plan to a file.